An administrator who wants to see, role by role, what an organization's RBAC (role-based access control) Roles grant for one particular Connector can get that view from the beta Claude API. The Connector's ID fills the `connector_id` placeholder in the path below, and the result covers each of the organization's RBAC Roles for that one Connector.

```
GET /v1/organizations/connectors/{connector_id}/rbac_roles
```

In the API reference this operation is titled List Connector RBAC Roles.